# Agent Proxy and the fetch tool in Claude Tag

When Claude works in a Slack channel through Claude Tag in an Anthropic-hosted environment, traffic to a website can leave by different routes, and each route answers to different settings.

The first route is Agent Proxy. Claude runs a command such as `curl` in its sandbox, and the command's request passes through the proxy. Domain entries, both allowed and blocked, govern these requests. A block covers them in the channels its bundle applies to, while Claude is working under its own identity. The proxy carries HTTP and HTTPS only. SSH and other non-HTTP protocols can't cross it, so adding a domain entry won't open a host to SSH.

The second route is Claude's built-in fetch tool. Pages it opens follow the network access setting of the environment, the compute configuration that the channel's sessions run in. Three consequences follow:

- The message "blocked by the network egress proxy" originates with the fetch tool. A domain entry won't clear it; the channel needs an environment that allows the host.
- When a host with a domain entry is still reported as blocked, the first step is asking Claude in the thread how it tried to reach the host.
- A block doesn't stop the fetch tool. Keeping it away from a host in new sessions takes an environment network access level below **Full access** that omits the host.

Web search is another case that blocks don't govern. Because a block doesn't cover every request, an admin who wants stronger control over a host also leaves it out of the environment's network access setting.